# Why two Claude Code sessions in different folders don't share cached context

Open Claude Code in one directory and again in another, and neither session reads what the other cached. Environment details sit near the beginning of every request: auto memory paths appear in the system prompt, and the opening of the conversation states the working directory, platform, shell, and OS version. Prompt caching needs the start of a request to match exactly, so these differences break the match. In practice, the cache scope is one machine and one directory.